**Suggested uses of the Jobber plugin**

The Jobber plugin brings context from a Jobber account into Claude, and its Claude marketplace listing suggests four ways to use it. The sentence reads: "Use it to see what needs your attention, check who owes you money, plan upcoming work, or turn a customer email into a ready-to-review quote." The first three concern understanding and planning the business, while the fourth produces a quote for the user to review.